Pairing an updated Model Context Protocol client with a server that predates server-side disconnect support raises no compatibility problem, and nothing changes for that combination. This is the finding for the "New Client + Old Server" case in SEP-1699, "Support SSE polling via server-side disconnect", created on 2025-10-22 for the Streamable HTTP transport. The assessment describes the design as accepted, and subsequent changes are tracked in the current MCP specification and its changelog.